**Q: Cancel won't compile with two arguments.** `client.Messages.Batches.Cancel(ctx, batch.ID)` in the Claude Go SDK. There are no options I care about, so what else does it want?

**A:** It wants a params struct as the third argument. To cancel a batch on the Message Batches API, the asynchronous interface for Messages API requests, pass an `anthropic.MessageBatchCancelParams` after the batch ID, even if you leave every field unset:

```go
canceled, err := client.Messages.Batches.Cancel(ctx, batch.ID, anthropic.MessageBatchCancelParams{})
if err != nil {
    log.Fatal(err)
}
```

The same convention applies to the other Go batch methods that take an ID. Fetching a batch, for instance, is written `Get(ctx, id, anthropic.MessageBatchGetParams{})`, with its own empty struct in the last position.